A new hire at a company selling a Claude-based SQL assistant picks up a ticket: build a shared storage bucket for all customers' safety data and a job that flags qualifying accounts. Digging through old email, she finds a note from Anthropic saying the company's customers apply to Anthropic themselves.

The note makes the ticket obsolete. For Enterprise Frontier Safeguards (EFS), in beta for customer traffic, some platforms are told that customers apply directly. Such a platform doesn't check anyone's eligibility, and it sets no mark on user profiles, the API records that separate one customer's requests from another's. The storage plan changes as well, because each customer holds their own bucket and key.

She should follow the steps in "Onboard a customer who applies to Anthropic". This route applies only where Anthropic has told the platform so.